**When an organization limited to billing customers can't bill a profile**

Anthropic may have limited your organization to billing customers. Under that condition, a user profile (your record for a customer) needs one extra setting before Linked billing, a beta feature of Claude Platform OAuth, can bill it. New profiles take the setting in the create request, and profiles that you made earlier take it through an update. The field is `access_type`, and the required value is `passthrough`:

```json
"access_type": "passthrough"
```